`top_k`, `top_p`, and `temperature` make up the full set of Claude API sampling parameters that can affect Anthropic's text watermark, the mark on text from supported Claude models. They do not have to be changed together to matter. On Claude Opus 4.6, Claude Sonnet 4.6, Claude Opus 4.5, Claude Sonnet 4.5, Claude Haiku 4.5, and Claude Opus 3 (access on request), a non-default value for a single one might produce output without the watermark. Developers who need the mark omit all three.